**Progress lines from the retrieval evaluation**

The retrieval evaluation in the Claude Cookbook guide to retrieval augmented generation (published July 2, 2024) prints running averages of precision, recall and Mean Reciprocal Rank (MRR) after every 10 items. In the recorded Level 2 (Summary Indexing) run, the early values swung widely: MRR read 0.85 at 10 items, fell to about 0.67 at 20 and finished near 0.77 at 100.

```
Processed 10/100 items. Current Avg Precision: 0.5000, Avg Recall: 0.8000, Avg MRR: 0.8500
Processed 20/100 items. Current Avg Precision: 0.4000, Avg Recall: 0.6750, Avg MRR: 0.6667
Processed 100/100 items. Current Avg Precision: 0.4533, Avg Recall: 0.7142, Avg MRR: 0.7733
```